Discovery and effective use are the two outcomes that an author wants from instructions packaged for Claude: the package should be found, and it should then be applied well. When reviewing a draft, the author can ask whether it is brief, whether its structure is sound, and whether it has been tried in actual use. Those checks correspond to the three marks of a good Agent Skill, which are conciseness, good structure and testing with real usage.